**Why do code execution files disappear after a paused turn?**

*Claude wrote files with the code execution tool, the Messages API returned `pause_turn`, I resent the messages, and the files were gone. I thought the history carried everything over.*

The message history doesn't preserve those files; the container ID does. `pause_turn` means the server-side tool loop reached its iteration limit. When that response includes a `container`, pass its ID in the `container` parameter of the continuation. Otherwise the next request starts a new container and loses the files from earlier in the turn. With the Python SDK:

```python
messages.append({"role": "assistant", "content": response.content})
continuation = client.messages.create(
    model="claude-opus-5-6",
    max_tokens=4096,
    messages=messages,
    tools=[{"type": "code_execution_20250825", "name": "code_execution"}],
    container=response.container.id,
)
```

With Resumable Messages (beta) enabled, follow that feature's continuation steps instead.